**Q: The Inference hooks connection test in claude.ai keeps failing with messages about the URL, IP, transport or secret. How do I read them?**

These **Test connection** results for Claude Enterprise Inference hooks each point to a different fix:

- **URL rejected:** The URL failed a structural check. Use `https://` on port 443.
- **Private or internal IP:** The URL's host is a private or internal IP address, an IPv6 address, or `localhost`. Use a publicly routable host for your AI security server.
- **Transport error:** DNS resolution, the TLS handshake, or the connection failed. It also appears when the hostname resolves to a private address.
- **Signing secret required:** Your organization has no signing secret, so the test would go unsigned. Click **Generate secret** under **Request signing** and test again.